**Q: Simple factual question that needs current info. Which Claude feature?**

Use web search. Claude's web search is best for straightforward, factual queries that can be answered with one or two tool calls, a tool call being a single action Claude takes with a tool, such as running a search. A question like "who won the Lakers game last night?" fits that profile.

Claude's research feature is meant for a larger job: comprehensive information gathering that needs five or more tool calls over 1-3 minutes and ends in an in-depth report. If one or two lookups will settle your question, web search is the better match.